Kenji switched on his team's guard plugin in a device policy file, and the plugin never loaded. He had left out the repository address because Claude Desktop on 3P already lists that marketplace in `allowedPluginMarketplaces`, so repeating it seemed pointless.

The repetition is required. When Claude Code managed settings name a plugin in `enabledPlugins`, Claude Code ignores the copy of that plugin that Claude Desktop delivers. It needs its own `extraKnownMarketplaces` entry, or the plugin doesn't load:

```json
{
  "extraKnownMarketplaces": {
    "acme-internal": {
      "source": { "source": "git", "url": "https://git.acme.example.com/claude-plugins.git" }
    }
  },
  "enabledPlugins": {
    "prompt-guard@acme-internal": true
  }
}
```

Here `acme-internal` stands for the `name` in the marketplace's `marketplace.json`, and `prompt-guard` for the plugin's name there. Kenji should also know which version arrives: Claude Code's own clone follows a branch or tag, not the commit that he pinned for Claude Desktop.